**Issuer registration came back "unconfirmed". That means it failed, right?**

Not necessarily. On the Compliance API activity `mcp_server_managed_auth_issuer_registered`, which records an administrator asking an MCP server's authorization server to trust an identity issuer for auto-connect (enterprise managed authorization), the `outcome` field has three values in practice. "success" means the authorization server accepted the issuer, and "refused" means it answered with a refusal. "unconfirmed" means no clear answer came back, so the issuer may or may not be trusted. To settle it, ask the connected service behind the MCP server. The schema for `GET /v1/compliance/activities` also lists a fourth value, "unspecified", but it is never emitted for this field.